A veterinary clinic's scheduling bot reuses a long set of appointment rules on every call. Its maintainer is weighing Claude Opus 5, Claude Opus 5.5 and Claude Sonnet 5.5, and most of the bot's input is that repeated text.

Since prompt caching serves repeated content from cache, the price of a cache hit (a read of stored content) matters most here. On Claude Opus 5.6 and Opus 5.5, a hit costs 0.05x the base input price, or $0.20 per million tokens. Claude Sonnet 5.6 and Sonnet 5.5 use the same 0.05x, which comes to $0.10.

Claude Opus 5 belongs to a different group. Every model outside those four, and outside Claude Fable and Claude Mythos 5.1 and 5.2 (which use 0.025x), charges 0.1x. For Opus 5 that means $0.50 per million tokens, two and a half times the Opus 5.5 read price.